**One multiplier does not fit every model**

A cost calculator that multiplies base input price by 0.10 for cached tokens gives the right answer for Claude Haiku 5.5 but overstates the bill for several other models. Claude Opus 5.6, Claude Opus 5.5, Claude Sonnet 5.6, and Claude Sonnet 5.5 need 0.05. Claude Fable 5.2, Claude Fable 5.1, Claude Mythos 5.2, and Claude Mythos 5.1 need 0.025. The quantity being computed, which is 10%, 5%, or 2.5% of base input depending on the model, is the prompt cache read price.